**Help desk conversation: can our nonprofit claim Claude API credits?**

**Volunteer:** Our nonprofit has a discounted Claude Team plan. Do we get the monthly Claude API credits, or only full-price teams?

**IT lead:** Discounted Team plans, Nonprofit and Scientists, get the regular Team amounts: $20 USD for each Standard seat and $100 USD for each Premium seat, pooled and capped at $500 USD. For comparison, Max includes $100 USD a month and Ultra $200 USD.

**Volunteer:** We only subscribed four days ago.

**IT lead:** Then wait. New subscribers can claim after 7 days on an eligible plan, and the plan must be active and in good standing.

**Volunteer:** I have a personal Pro plan too. Could that one claim?

**IT lead:** No. Free, Pro, and Enterprise plans aren't eligible.

**Volunteer:** Can I do the Team claim myself next week?

**IT lead:** Only if you hold two roles. On a Team plan you need to be the Primary Owner or an Owner; on Max or Ultra it would be the subscriber. You also need the Admin or Billing role in the Claude Console organization that will receive the credits.

**Volunteer:** We don't have a Console organization.

**IT lead:** Create one at platform.claude.com first, or do it partway through the claim flow.

**Volunteer:** And if the API credits option never shows up?

**IT lead:** Subscribers who aren't eligible don't see it on their settings page. If we meet every condition and it's still missing, we contact support.